`/seo-audit` in the Marketing plugin of Anthropic's anthropics/knowledge-work-plugins repository sets heading and keyword rules in its on-page checklist. Each page should have exactly one H1 tag, and it should include the primary keyword, a high-intent term tied directly to the product or service. H2 and H3 headings should form a logical hierarchy and use secondary keywords where natural. The primary keyword should appear in the first 100 words and be used naturally throughout, without being over-stuffed.